**Three things to confirm before a decisionmaker reads the assessment**

Accuracy, good law status and current enforcement posture should be confirmed for every citation in a feature risk assessment before it reaches a decisionmaker. Westlaw, CourtListener or the firm's own research platform can serve as the checking tool. The check matters because an AI model generated the cited cases, statutes, regulations and enforcement actions without verification against a primary source, particularly those under Regulatory landscape and Precedent. The warning comes from feature-risk-assessment, a skill in the product-legal plugin of Anthropic's claude-for-legal repository, which holds that an assessment resting on a fabricated enforcement action is worse than having none.